The "no longer available" agent warning in Claude Code shows up when you resume a session that was running a custom agent, chosen with `--agent` or the `agent` setting, and Claude Code finds no agent with that name. The resume still goes ahead, but on the default tools and system prompt, so the agent's tool restrictions stop applying:

```text
This session was running agent 'code-reviewer', which is no longer available (no agent by that name in /home/you/project). Continuing with the default tools and system prompt — the agent's tool restrictions no longer apply. To restore it, re-create the agent, or resume with an explicit --agent <name>.
```